**Controlling thinking depth on Claude Sonnet 5.5 without a token budget**

A developer who wants Claude Sonnet 5.5 to reason more deeply, or to respond faster and at lower cost, cannot do it by assigning a number of thinking tokens. The `budget_tokens` setting does not exist for this model. Thinking on Claude Sonnet 5.5 is adaptive, meaning that the model decides how much to think for each request, and the developer steers that decision with a named level from `"low"` to `"max"`. That level is the effort setting, passed in a Python Messages API request like this:

```python
output_config={"effort": "xhigh"}
```